**The MCP tunnel deployment directory**

The deployment directory holds the files of a Claude Enterprise MCP tunnel stack run with Docker Compose, and the remaining setup commands run from it. Two commands create it, along with its `config` and `data` subdirectories:

```bash
mkdir -p mcp-tunnel/config && cd mcp-tunnel
sudo install -d -m 0700 -o 65532 -g 65532 data
```

The second command gives `data` mode `0700`, with 65532 as both owner and group. Check the host first: when a tunnel stack already runs there from a directory called `mcp-tunnel`, choose a different install name, since reusing it replaces the existing containers and can overwrite files.